A Linux VM with a Docker Compose release older than 2.24 doesn't qualify for hosting the MCP tunnel stack in Claude Enterprise, and cosign below version 3 falls short as well. The engineer also needs OpenSSL 3 and a user account that can use Docker and `sudo`. Either a Linux host or a VM is acceptable. Together, these conditions make up the deployment prerequisites for the Docker Compose setup of an MCP tunnel.